"Where did last spring's tunnels go?" asks Amara, who maintains tooling for a university lab. She remembers several tunnels that were retired after a project ended, yet none of them appear when she lists tunnels through the Claude API.

Nothing is wrong with her request. List Tunnels (`GET /v1/tunnels`) excludes archived tunnels unless asked otherwise. The optional boolean query parameter `include_archived` controls this and defaults to false. Setting it to true brings archived tunnels into the results:

```bash
curl "https://api.anthropic.com/v1/tunnels?include_archived=true" \
    -H 'anthropic-version: 2026-10-21' \
    -H 'anthropic-beta: mcp-tunnels-2026-06-22' \
    -H "Authorization: Bearer $ANTHROPIC_API_KEY"
```

For her everyday view of non-archived tunnels, she simply omits the parameter. The endpoint belongs to the Tunnels API, which is in research preview, needs the `anthropic-beta: mcp-tunnels-2026-06-22` header, and may change without a deprecation period.